A real-estate listings app writes property summaries with Claude Opus 5.6 on Amazon Bedrock. When the team set up Anthropic's enterprise safeguards, AWS confirmed that zero data retention was on for that model, so they never connected storage of their own. Now a developer wants to route short captions to a different Claude model by changing one configuration value.

That change needs a conversation first. Under Enterprise Frontier Safeguards (EFS) on Amazon Bedrock, a beta offering, skipping the Amazon S3 bucket is allowed for Claude Opus 5.6 when AWS confirms zero data retention for it. Teams shouldn't assume the same holds for any other model.

Before sending caption traffic to the second model without a bucket, the developer asks AWS about that specific model. The general rule remains that EFS on Bedrock is live only once the customer's own S3 bucket is connected.